**Q: I'm not a developer, so the coding stories don't tell me much. What did people outside engineering at Smartsheet do with Claude?**

IT support is the example with a number attached. Smartsheet reported that Claude-powered agents handled routine IT requests and took care of 30% of helpdesk tickets automatically, which reduced the ticket queue for the support team.

Other uses emerged across functions after the company-wide launch of Claude Enterprise. A technical account manager built a predictive churn scoring pipeline that connected Snowflake health data to Smartsheet, and sales teams scaled their personalized outreach. These examples come from Anthropic's case study on Smartsheet's early 2026 deployment.